# Will this Claude Code session have a retrievable transcript? Five questions

The Compliance API returns session transcripts to Claude Enterprise organizations through local endpoints (sessions on users' machines) and remote endpoints (sessions in the cloud). Answer these questions in order for any Claude Code session.

**1. Where did it run?** In the terminal, Claude Desktop, or an IDE extension on the user's machine, it is a candidate local session, so skip to question 3. If it was a Claude Code cloud session or cloud scheduled task, go to question 2.

**2. Does the cloud session belong to a project in the new projects experience?** If not, it is not returned, because running in the cloud does not make it a remote session. Remote sessions come only from Cowork, Claude Tag, Claude Duet, and the new projects experience. If it does belong to one, look in the remote family, which returns a project's conversation and threads wherever they run, under `product_surface` `claude_projects` (beta coverage).

**3. How did it reach Claude?** Sessions authenticated with a Claude Console Developer API key are not returned. Neither are sessions run through a third-party cloud platform such as Amazon Bedrock, Claude Models on Google Cloud (Google managed), or Microsoft Foundry.

**4. Was capture active?** The organization must have the Compliance API enabled, and the user must be signed in with a Claude Enterprise account.

**5. Is zero data retention (ZDR) in effect?** If so, the session is excluded from lists, and the retrieve and messages endpoints return 404.

A local session that passes questions 3 to 5 appears as `claude_code`, with stable coverage. The Compliance API is Anthropic's recommended route to session content. Claude Code monitoring is the OpenTelemetry-based alternative, and Cowork's counterpart is its OpenTelemetry logging.